For agentic work on the Claude API, `max_tokens` (the cap on response length) should be set to 64,000, which is also the published starting point at `xhigh` or `max` effort. Where a single cut-off attempt is costly, it can go up to the model's maximum output. Responses that large should be streamed. One override applies: if the Effort documentation recommends a `max_tokens` value for the target model, that value replaces the 64,000.

```json
{"max_tokens": 64000}
```